Reading an agent's work in a browser would suit the developer of a crossword-clue generator better than the terminal, but he has set up no sign-in for his self-hosted Claude Managed Agents Compose stack.

The console on a self-hosted server requires single sign-on. For a trial on the development stack, the release ships a mock sign-in provider. He checks that port 8080 is free, then restarts the stack from the terminal he reserves for `docker compose`:

```bash
export COMPOSE_FILE=docker-compose.yml:docker-compose.oidc.yml
docker compose up --build -d
```

This step is optional, and it is for throwaway data only: the mock provider hands an administrator's token to anyone who reaches it. On Docker Desktop the sandbox containers can reach it, and under some Docker Engine releases before 28.3.3, so can machines on his network.